**Resource limits of Anthropic-hosted Claude Code cloud environments**

Resource limits apply to every Claude Code cloud session that runs in an Anthropic-hosted environment. The ceilings are approximate and may change over time:

* 4 vCPUs
* 16 GB of RAM
* 30 GB of disk

The session's virtual machine may stop a task that needs significantly more memory than this. Large build jobs and memory-intensive tests are examples of such tasks.